**Trend, location, keyword reports in Local Falcon for Claude: which tools?**

Each of those three report types has a matching pair of tools in the Local Falcon plugin, as listed in the Claude marketplace. One tool in each pair starts with "list" and ends in the plural "Reports"; the other starts with "get" and ends in the singular "Report".

```
listLocalFalconTrendReports
getLocalFalconTrendReport
listLocalFalconLocationReports
getLocalFalconLocationReport
listLocalFalconKeywordReports
getLocalFalconKeywordReport
```

So trend reports use `listLocalFalconTrendReports` with `getLocalFalconTrendReport`, location reports use `listLocalFalconLocationReports` with `getLocalFalconLocationReport`, and keyword reports use `listLocalFalconKeywordReports` with `getLocalFalconKeywordReport`.